A failed self-restart doesn't lose a saved Claude Code conversation. When the new process can't be started, as can happen during a `/tui` change to or from fullscreen rendering, Claude Code ends with exit status 1 and the conversation stays on disk. Recover it by launching `claude`, entering `/resume`, and choosing it, widening the session picker when it doesn't appear. The message for this case is `Claude Code couldn't restart. Your conversation is saved. Start Claude Code again and run /resume to pick it up.`